**`marketplace_*` activity types**

The `marketplace_*` types in the Claude Compliance API (`GET /v1/compliance/activities`) log admin actions on an organization's plugin marketplaces. `marketplace_created`, `marketplace_updated` and `marketplace_deleted` cover the marketplace itself. `marketplace_manager_role_assigned` means an admin allowed an RBAC (role-based access control) custom role to manage a marketplace, and `marketplace_manager_role_unassigned` means an admin stopped the role from doing so. `marketplace_webhook_provisioned` and `marketplace_webhook_deleted` record an admin provisioning or removing the marketplace's GitHub push webhook.